A systems administrator at a publishing house gets a message from an editor: "Did my request for a higher spending cap go through?" She has a terminal open and no wish to set up a project just to check.

One curl command against the Claude API answers it. The List Spend Limit Increase Requests endpoint responds to a `GET` on `/v1/organizations/spend_limit_increase_requests`:

```bash
curl https://api.anthropic.com/v1/organizations/spend_limit_increase_requests \
    -H 'anthropic-version: 2026-10-21' \
    -H "Authorization: Bearer $ANTHROPIC_API_KEY"
```

The command sends two headers. `anthropic-version` carries `2026-10-21`, and `Authorization` carries the word `Bearer` followed by the key stored in the `ANTHROPIC_API_KEY` environment variable. The double quotes on that line let the shell substitute the key. With no query parameters, the call uses the default `limit` of 20, covers all statuses and puts the most recent first, so a fresh request from the editor appears near the top of `data`.